`enabled = false` is how a Terraform configuration keeps Claude off in a Claude Tag channel or workspace (beta API, Claude Enterprise organizations only):

```hcl
settings = {
  enabled = false
}
```

Omitting `enabled` clears it, and Claude is on when no settings level sets it. Clearing a stored `false` therefore turns Claude on unless the inherited value is `false`. Clearing a stored `true` turns Claude off if the inherited value is `false`. The example also clears `instructions`, `model`, `environment_id`, and `guest_policy`, since it omits them.